**Tool-name position in Claude Code deny rules**

A deny rule blocks an entire tool only when it matches in the tool-name position. These forms qualify:

```
Bash
Bash(*)
"*"
"mcp__*"
```

The first is a bare tool name, the second is its equivalent, and the last two are tool-name globs, with `"mcp__*"` matching only MCP tools. Scoped deny rules such as `Bash(rm *)` behave differently, as do all allow and ask rules. Claude Code checks them when Claude attempts a call, so the tools Claude sees stay the same and the prompt cache prefix stays intact.